**Getting data ready for a DataRobot project**

Uploading a dataset, managing datasets and validating data are the tasks a user faces when preparing data for a DataRobot project. The Claude marketplace plugin DataRobot Agent Skills lists data preparation among its AI/ML workflow areas and includes a skill with both tools and guidance for these tasks. It appears in the plugin under the name `datarobot-data-preparation`.